Dana pushes settings to a hospital finance department's laptops from a device-management console. After she rolls out Claude Desktop on third-party (3P) with single sign-on to the department's LLM gateway, an accountant sends her a screenshot of this message:

```
no credential configured for provider "gateway": set inferenceCredentialKind or one of the credential fields
```

The message means `inferenceCredentialKind: "interactive"` isn't present in the configuration that Claude Desktop is using. The key has to be added wherever the app gets its configuration, so Dana checks how her devices are set up. Her managed profile doesn't set `bootstrapUrl`, so the fix is to add `inferenceCredentialKind: "interactive"` to the profile she pushes to devices. The instruction holds only for that setup: when the configuration comes from a bootstrap server, the key must be returned in the server's response, and a copy in the managed profile has no effect.